**Cheap questions about a Claude Code conversation while its cache is warm**

As long as a Claude Code conversation's prompt cache is still warm, you can ask about that main conversation and pay little more than the cost of the answer. The low cost depends on the warm cache, and it covers questions asked in the terminal's overlay about the main conversation. The feature with this property is the side question, started with the `/btw` command.